`inferenceFoundryBaseUrl` ("Azure AI Foundry base URL") is a string key in Claude Desktop on 3P (third-party), available since version 2.110.0. It holds the full base URL, path included, of a gateway or proxy in front of Foundry, and it replaces `https://RESOURCE.services.ai.azure.com/anthropic`. Point it only at a gateway or proxy that your organization runs. Requests sent there carry the credential that the app would send to Foundry, which is the user's Entra ID token, the API key or the helper script's output.